Every week, Odalys gets the same support email: a new customer of her property-management software wants to connect its remote MCP server to Claude and needs OAuth credentials. She creates a client by hand, sends back the ID, and the customer waits a day to get started.

That manual step goes away if her authorization server supports either Client ID Metadata Documents (CIMD) or Dynamic Client Registration (DCR). With one of them in place, customers who add her server by URL as a custom connector in Claude can connect without registering a client with her first. For CIMD, Claude presents a document that Anthropic hosts for it. For DCR, which follows RFC 7591, the `/register` endpoint receives `application/json`, and Claude is registered as a public client, so she should rotate refresh tokens. Claude waits up to 10 seconds for the registration endpoint to respond.